**Putting files back as they were at an earlier message**

If edits made during a Python Agent SDK session need undoing, the files can be returned to how they stood at a particular user message. This is only available with file checkpointing turned on through `enable_file_checkpointing=True`. With that setting in place, pass the user message's ID to the `rewind_files()` method of `ClaudeSDKClient`.

```python
from claude_agent_sdk import ClaudeSDKClient


async def undo_edits(client: ClaudeSDKClient, user_message_id: str) -> None:
    # requires enable_file_checkpointing=True
    await client.rewind_files(user_message_id)
```